**Mirroring Claude Tag domain entries into a database from Java: which columns?**

*I have `match` and `action` covered. What metadata does the server add?*

A domain entry, meaning an allow or block rule in a Bundle, comes back from the Claude Tag API (beta, Claude Enterprise organizations only) with these additions:

- `id`: the entry's ID, which starts with `apr_`.
- `type`: always `bundle_domain`, read with `_type()` in Java.
- `bundle_id`: the Bundle's ID, `bundleId` in Java.
- `read_only`: a boolean that is `true` for a read-only entry, `readOnly` in Java.
- `created_at` and `updated_at`: RFC 3339 timestamps for when the entry was added and last changed.

Java and PHP spell the timestamps `createdAt` and `updatedAt`, while C# and Go use `CreatedAt` and `UpdatedAt`. Responses also include `match.condition`, which the API can't set.